**The connector at mcp.popt.in and its four skills**

Four skills ship alongside a connector pointing to `mcp.popt.in` in one Claude marketplace plugin. One reviews performance (`analyze-poptin-performance`), one organizes audiences (`manage-poptin-audiences`), one handles email campaigns (`manage-poptin-email-campaigns`), and one manages popups (`manage-poptin-popups`). The connector is called Poptin, and the package that contains it and the four skills is the plugin "Email Marketing & Pop Ups - Poptin".